# When memory changes reach running sessions in Claude Desktop on 3P

Claude Desktop on third-party (3P) stores Claude's memory as Markdown notes on the device. Three actions turn memory off, and each treats work in progress differently by app version. A *turn* here is Claude's work in response to one message.

The first action belongs to the administrator: the `mcp__memory` entry in `disabledBuiltinTools`, honored from Claude Desktop 19.9903.0. Turning off the **Memory** switch under **Capabilities** adds that entry. The Enterprise Admin Console has the switch, and so does the in-app configuration window in Claude Desktop 20.3155.0 or later. From version 20.24353.0, once the app applies the entry, it counts in a turn that is under way, except in a command or upload that Claude had already begun. On earlier versions, a session that began before the entry follows it the next time the session starts.

The second action is a user's pause, which keeps the notes. Before 19.9903.0, sessions that started while memory was on can still read and save notes. From 19.9903.0, every task and Chat conversation on the device obeys the pause from its next message. Version 20.24353.0 extends the pause into the current turn, again excepting a command or upload already begun.

The third action is a user's reset, which deletes the notes. Deletion doesn't remove what earlier sessions have already read, and Claude can save that content again if the user turns memory back on. Older versions leave further gaps: before 20.24353.0, a turn under way can save a new note until it ends, and before 19.9903.0, Claude can also save new notes when the user continues an earlier session.